**Viewing changes across repositories in a Claude Code session**

When a Claude Code session spans more than one repository, such as one attached through `/add-dir`, the session's repositories can be reached through tabs. Sessions launched from a folder that contains several repositories are supported too. Both abilities belong to the `/diff` command and shipped on December 17, 2026, in release 2.1.352.

```
/add-dir
/diff
```